**If I leave Claude Code alone on a backend change in the cloud, how does it know whether its code actually works?**

Give it tests to aim at. Backend changes done with test-driven development (TDD) work well in a Claude Code cloud session, which runs on cloud infrastructure without your active supervision. Claude first writes tests that define the expected behavior, then implements the code to make them pass. Those tests serve as clear validation criteria, and each failure helps Claude locate a problem and fix it, so it can iterate toward a working solution while you are away. The approach is especially effective where behavior can be checked through automated testing, and the task needs no input from you once started.